**Fleet management at Spotify: automating code maintenance**

A code base needs maintenance, and the load rises when code accumulates faster than the staff who look after it. Spotify met this problem directly. Speaking to Boris Cherny in an Office Hours interview, Chief Architect and VP of Engineering Niklas Gustavsson said that 5 or 6 years earlier the company had found its code growing roughly seven times faster than the number of engineers supporting it. For a company with an endless supply of ideas to ship to users, he said, being bogged down by maintenance was not a good place to be.

Spotify responded by automating as much of that work as possible. Much of it was dull: moving to the latest Java version, updating a library, or switching from one API to another across all the code.

The infrastructure built for this purpose is called **fleet management**. Under the older approach, Spotify sent a migration description or tutorial to all teams, and each team migrated its own components by hand. Fleet management was conceived to apply mutations, meaning code changes, to the entire code base across thousands of repositories.

Large language models (LLMs) entered early. Gustavsson dated the first attempts at LLM-driven code changes to the "early GPT days," before Claude, and said they were a struggle. After a while the team figured out how to combine LLMs and judges, and got results he called inspiring. He qualified this: they did not fix all of Spotify's problems, but they gave insight into where things were heading.

Cherny's question that prompted this history traced a longer arc, running from Spotify's earliest experiments with models, to building Honk, to building background agents on the Claude Agent SDK.